**Q: I assumed a session in the law-student bar-prep-questions skill hands me all the questions at once, picked at random, with an answer key at the end. Is that how it works?**

It works differently on each count. The bar-prep-questions skill in Anthropic's claude-for-legal repository tells Claude to read `session_history`, the record of earlier sessions, and weight the questions toward subtopics you have missed before.

Questions are presented one at a time. After each one, Claude shows the correct answer and explains why each wrong answer is wrong. The skill's jurisdiction handling applies to those explanations too, so a difference between the UBE/majority rule and your jurisdiction's rule is stated explicitly.